Start every run with no spending ceiling, watch it, and clamp it only if it gets expensive: that is the plan of a developer whose app researches used pianos for buyers. The clamp would be an update call sent while the run is under way.

Claude Managed Agents (beta) does not allow that order. The session `budget`, a hard cap on list-priced spend, is optional but create-only. A session that starts without one can never be given one. Session update (`client.beta.sessions.update` in Python or TypeScript) can change an existing budget or remove it, and nothing more.

A workable design sets a cap in every create call and adjusts it later:

```json
{
  "agent": "agent_abc123",
  "environment_id": "env_abc123",
  "budget": {
    "type": "limit",
    "max_list_cost": { "amount": "2500", "currency": "USD" }
  }
}
```

The amount is in cents, so this cap is $25.00.